With the setup token, a holder can add a certificate authority (CA) to a Claude Enterprise MCP tunnel or revoke one from it. This token is readable by any forward proxy that intercepts TLS on the tunnel stack's connections. Choosing "Exempt the tunnel client" doesn't change that: the exemption hides the connect token, while the proxy still sees the setup component's requests and the setup token that they carry.